# Troubleshooting: the Claude Agent SDK ignores my output style or CLAUDE.md

Output styles are markdown files that change Claude's role, tone, and output format; CLAUDE.md supplies project instructions. When either seems to have no effect in a `query()` call, work through these checks.

**TypeScript: `outputStyle` is in the wrong place.** It is not a top-level field of `Options`. Nest it under `settings`, or aim `settings` at a settings file containing it:

```typescript
const options = { settings: { outputStyle: "Explanatory" } };
```

**Python: `settings` has the wrong kind of value.** The option accepts a JSON string, such as `'{"outputStyle": "Explanatory"}'`, or a path to a settings file that sets `outputStyle`.

**The style is not loaded.** The SDK loads output styles when the options include `settingSources: ['user']` or `settingSources: ['project']` in TypeScript. The Python equivalents are `setting_sources=["user"]` and `setting_sources=["project"]`.

**Project conventions are missing.** If you set `settingSources` (or `setting_sources`) yourself, it has to include the level that holds your CLAUDE.md, such as `"project"` for a project-level file. An empty `settingSources` array prevents CLAUDE.md from loading.

**Engineering guidance disappeared after activating a custom style.** A custom output style omits the software engineering instructions of the `claude_code` preset, the prompt the Claude Code CLI uses. Add `keep-coding-instructions: true` to the style's frontmatter to retain them beneath your own instructions.

**`keep-coding-instructions: true` changed nothing.** The session may be on the shorter system prompt, which does not contain those instructions; they exist only in Claude Code's full system prompt. Set `CLAUDE_CODE_SIMPLE_SYSTEM_PROMPT` to `0`, which picks the full prompt whichever model is in use.